A junior analyst at a regional bank has spent the week rebuilding default and loss calculations in spreadsheets, and she wonders whether something ready-made exists that she could add to Claude instead. The Claude plugin marketplace on claude.com lists a plugin for this kind of work, Pyvar Credit Risk, which offers 55 credit-risk functions.

Its coverage spans PD/LGD/EAD (probability of default, loss given default and exposure at default), IRB/SA (the internal ratings-based and standardised approaches), the full XVA suite of valuation adjustments, IFRS 9 ECL (expected credit loss), CDS (credit default swaps), SA-CCR (the standardised approach for counterparty credit risk) and scoring. She can compare that list with her spreadsheet tabs to see what overlaps. The listing is at https://claude.com/marketplace/plugins/pyvar-credit-risk, and it carries an "Add to Claude" link that opens in a new tab.